**`file` and `github_repository` session resources**

`file` and `github_repository` are session resources in Claude Managed Agents (beta), and they are features of the cloud environment, where Anthropic runs the sandbox and manages file and GitHub repository mounting. Neither resource is available in a self-hosted sandbox, the option where tools run on your own infrastructure. There, staging input files is your job, and so is mounting any GitHub repository the agent needs.